**Claude Code screen reader mode: three ways to enable it**

Claude Code's screen reader mode, which renders the command-line interface as plain text for screen reader users, can be turned on in any of three ways. One is a command-line flag:

```
claude --ax-screen-reader
```

Another is an environment variable:

```
CLAUDE_AX_SCREEN_READER=1
```

The third is an entry in the Claude Code settings:

```
"axScreenReader": true
```

Any one of the three is enough to opt in.